With setup finished and a meeting starting soon, the only in-house lawyer at a design studio wants a quick, small way to judge whether the tool understood her positions. The cold-start-interview skill of the `commercial-legal` plugin, in Anthropic's claude-for-legal repository, gives Claude a suggestion for this. After listing the plugin's capabilities, Claude is to say: "Triage an inbound NDA you're sitting on — it's a 2-minute feel-out of how the playbook reads." An NDA is a non-disclosure agreement, and the playbook is the set of contract positions recorded during the interview. The triage runs through `/commercial-legal:review` and rates the NDA GREEN, YELLOW or RED. If she would rather start elsewhere, the scripted offer continues with an alternative: "Or tell me what's on your plate and I'll pick."